Traffic to a news-digest service peaks every morning, and the developers worry about exhausting their allocated Claude capacity. They recently turned on prompt caching but have no evidence that it helped.

Their Claude Console organization can get that evidence from the Usage and Cost API. Its data serves to monitor product performance, to check whether a system change improved things, and to drive alerting. It also guides the tuning of prompt caching or individual prompts so that rate limit capacity is spent efficiently. The usage endpoint, `/v1/organizations/usage_report/messages`, measures uncached input, cached input, cache creation, and output tokens in `1m`, `1h`, or `1d` buckets, so the team can compare mornings before and after the change.

Admin API credentials are required. This API is legacy; new integrations should use the Usage and Cost Analytics API (beta).